**What a workflow run adds beyond a roster**

A dynamic workflow run in Claude Managed Agents (beta) has many agents work through a job's pieces in phases, in the background. Its edge over a roster, the list of delegate agents in `subagents.predefined_agents`, appears once the pieces outnumber what the roster can run at once. A session holds 25 child threads at a time, so a roster would take the surplus in batches, whereas the run finishes all the pieces with no batching. Every agent in the run uses tokens, so set a session budget.